A Usage and Cost Analytics API report grouped by both claude.ai project and project tag (beta, Claude Enterprise only) returns one row per combination of project and tag value that has usage or cost. A `null` marks usage with no project or no value. With the tag key `cost_code`, a month might show Market analysis with `CC-4410` at $864, `null` with `null` at $500, Contract review with `CC-4410` at $300, and Office move with `null` at $150. Grouping only by the tag yields one row per value and merges untagged usage into a `null` row.